Mei runs several mods at once and wants to know who keeps asking for her settings: Claude Code itself, or one of the add-ons she picked up last week.

Inside a Claude Code mod's `settings.read` hook, the answer is on `next.origin`, a property of the `next` handler the hook receives. When Claude Code is the reader, `next.origin` is `{ plugin: 'engine', tier: 'core' }`. When a mod is the reader, its `plugin` field holds the calling mod's name.

```javascript
on('settings.read', async ($, e, next) => {
  $.ui.log('Settings read by ' + next.origin.plugin)
  return next(e)
})
```

Mei sees reads by Claude Code only on v2.1.304 or later, since the hook needs that version to run for them. With a Team or Enterprise login or a managed machine, the built-in guard can skip the hook in a mod she installs or loads with `--plugin-dir`.